A Claude Cowork prompt for an analysis task works best when written like a brief to a capable colleague. It opens with the goal, such as a growth comparison for a board meeting. It names the sources, for example a folder of board decks and FRED for economic data. It sets a clear boundary on the data, such as Q1 through Q4 2025, and says what the deliverable is and where Claude should save it. After that, the user lets Claude run.